Losing one Model Context Protocol (MCP) server leaves a Claude Managed Agents (beta) session alive. Whether the server is unreachable or refuses the credential it was given, the session starts and accepts interaction. A developer might halt further interaction on the error, rotate the credential, or accept working without that server's tools, and the platform leaves the choice open. Another connection attempt comes the next time the session moves out of idle and into running, the `session.status_idle` to `session.status_running` transition.